**Q: What counts as an "extension" in MCP?**

SEP-2133, the Model Context Protocol (MCP) proposal created on 2025-01-21, defined an extension as an optional addition to the specification that defines capabilities beyond the core protocol. It described three sorts of functionality that extensions can enable. Modular functionality is a distinct feature, with authentication as the example. Specialized functionality covers things like industry-specific logic. Experimental functionality means features being incubated for potential inclusion in the core. In every case the addition is optional, so it is not forced on all implementations. This definition comes from a Final proposal kept as a historical record; the current MCP specification holds the authoritative requirements.